With `pushMessages()` or `setMessagesParams()`, TypeScript and PHP code can put a failed turn into the state of the Claude SDK tool runner (beta). Doing so has an effect: if a turn that stopped with `schema_enforcement_failed` is added as the last message, the runner executes its tool calls. That stop reason, on models later than Claude 5.5, means the response didn't match your schema. Keep that turn out of the messages you supply.